Claude Code GitLab CI/CD (beta) on Google Cloud's Agent Platform requires a Google Cloud project prepared in two ways: Google Cloud's Agent Platform API is enabled, and Workload Identity Federation is configured to trust GitLab OIDC. Workload Identity Federation is what allows GitLab CI jobs to impersonate a service account. That service account must be a dedicated one that holds only the required Agent Platform roles.